An existing install of a Claude Enterprise MCP tunnel stack on Kubernetes owns two things that a new Helm install should not touch: its name and its files. Reusing the name can replace the stack that is running. Writing the new `values.yaml` in a fresh directory lets the older install keep the files that it has. Leave the existing install as it is, and set up the new one separately.